**I figured platforms only lag on the newest models, so an older one like Opus 4.6 must have background compaction everywhere. True?**

No. Claude Opus 4.6 has the same gaps as newer models. Four models share one availability pattern for background compaction (beta, the async form of conversation summarization): Claude Fable 5.2, Claude Opus 5.6, Claude Opus 4.6 and Claude Sonnet 4.6. All four are supported on the Claude API, Amazon Bedrock (bedrock-runtime), Claude Platform on AWS, Claude Models on Google Cloud (Google managed) and Microsoft Foundry (hosted on Anthropic). None of them appears on the list for Amazon Bedrock or for Microsoft Foundry (hosted on Azure). Note that Amazon Bedrock and Amazon Bedrock (bedrock-runtime) are listed separately, with different models.